A person who typed a follow-up in Claude Desktop while a Research run was underway gained a defined outcome on 2026-08-18: the app held the message and delivered it when the report was ready. The release notes for v1.32885.1 called this addition message queueing during Research and filed it under the General heading.